`com.anthropic:anthropic-java` identifies the Anthropic Java SDK by its Maven coordinates: groupId `com.anthropic` and artifactId `anthropic-java`. Declaring it as a dependency installs the library used to work with Claude Managed Agents (beta) from Java, including the calls that create agents, environments and sessions. The declaration below uses version 3.24.0 as an example.

```xml
<dependency>
    <groupId>com.anthropic</groupId>
    <artifactId>anthropic-java</artifactId>
    <version>3.24.0</version>
</dependency>
```